A technical writer has a rule in Anthropic Sandbox Runtime (srt) that refers to a folder with square brackets in its name. The folder did not exist when his current sandboxed command started, and he creates it midway. He asks when the rule will start treating the name as a real folder.

srt reads an entry containing `*`, `?`, `[` or `]` as a pattern, and also as the path it spells if the part holding those characters exists on disk. It looks at what exists when the command is wrapped, meaning when it is prepared to run in the sandbox. A folder created later therefore counts from the next command on.

Windows differs. There srt looks at `initialize()`, so a folder created afterwards counts only from the next `initialize()`.